**Decision guide: choosing child safety detection for a product built on Anthropic's API**

No single architecture is correct for a child safety program. What is viable depends on four things: the platform, its size, the surfaces where users can engage, submit or generate content, and the jurisdiction. Anthropic does not require any specific vendor or program.

**Do users upload or generate images or videos, or interact with other users?** If so, the developer can implement detection on their own infrastructure.

**Build or buy?** An organization may build custom classifiers tailored to its own threat model. For many, a vendor or partner solution may be the more practical path, and several providers offer hash-matching or image, video or text classifiers.

**Which outside services does Anthropic give as examples?**

| Need | Option |
|---|---|
| Matching content against known CSAM (child sexual abuse material) | Thorn's Safer, a widely deployed option with hash-matching |
| Catching novel material and grooming signals | Classifiers in Thorn's Safer |
| Hash lists and a URL blocklist | Internet Watch Foundation (IWF), whose services for detecting, blocking and responding to CSAM are offered to its member companies |

Naming these services is not an endorsement by Anthropic.

**Unsure how to compare them?** The Tech Coalition's Pathways program can help companies evaluate and access detection options suited to their platform. It costs nothing and is aimed at startups and small to mid-sized platforms. The Tech Coalition, an industry alliance against online child sexual exploitation and abuse that counts Anthropic as a member, can be contacted for an initial consultation.